Buyers using a property-research app type "be really thorough" before nearly every question about a neighborhood. Its developer would rather offer one toggle that lasts for the whole conversation.

The pattern that fits on Claude Platform is an orchestration mode, a session-level switch shown in Anthropic's Python example with `claude-opus-5-6`. While it is on, the model gives each substantive request maximum thoroughness: it scouts the task itself first, then by default fans the work out to parallel subagents (separate helper conversations). Once it is off, the orchestration tool is still there but returns to per-request opt-in.

The developer builds the toggle with mid-conversation system messages, which need a model and platform that support them. Fan-out multiplies token usage, so the toggle belongs on questions that justify the cost.